**Q: I've just started using the small-business plugin, and I noticed that cash-flow-snapshot has a reference file called v2_sources.md. Does it change how my forecast is calculated?**

It changes what the forecast can see, and the calculation stays the same. The cash-flow-snapshot skill belongs to Anthropic's small-business plugin, in the GitHub repository anthropics/knowledge-work-plugins. Its "More sources" file, v2_sources.md, adds extra data legs, meaning further inputs to the same forecast model: accounting ledgers, Shopify and Ramp. In the file's words, "The logic is unchanged — these widen what it can see."

The file also tells Claude to pull everything in one parallel batch. Its reason is the owner's patience: "A forecast that touches five systems serially is a forecast the owner stops waiting for."